Legacy workspace keys should be kept out of new Claude API integrations. This type of Developer API key results when **Linked account**, the Claude Console setting for who a key acts as, is **Not linked**. The same setting offers two other values: your own name, marked **(you)**, for a personal key, and a service account for a service account key, which only organization admins can select.